The Levels connector for Claude provides ten tools beyond those for creating entries, deleting entries and retrieving glucose-related data. Eight begin with `get_`: `get_check_ins`, `get_insights`, `get_lab_results`, `get_lab_upload_link`, `get_log`, `get_message_thread`, `get_profile` and `get_program`. Two begin with `list_`: `list_clients` and `list_health_documents`. The connector, listed in the Claude marketplace, brings a user's Levels glucose, meal and lab data into Claude.